**Two outcomes for an unconfirmed account calling Claude Opus 5.6**

Either the data is kept or the call is refused. Those are the possibilities when an Amazon Bedrock account calls Claude Opus 5.6 and neither AWS nor Anthropic has confirmed it for zero data retention. Refusal happens with retention switched off; following the instructions on the model's card, found in AWS's Anthropic model cards, turns on 30-day retention. Storage of prompts and responses happens with retention already on, as it might be for Claude Fable. The model runs for such accounts only under a retaining mode such as `aws_review`.